**Q: Our create-session call on Amazon Bedrock returns a 400 that names `budget`. My retry loop keeps hitting the same error. Should I have the code drop the field automatically?**

Only if you accept a session with no spend ceiling. In Claude Managed Agents on Amazon Bedrock (beta API), `budget` is the enforced spend ceiling for a session. If the service does not support the field, `POST /anthropic/v1/sessions` fails with a 400 error that names `budget`, and the session is not created. A retry does not help, so stop the loop on this error.

Sending the request again without `budget` asks for an uncapped session. An automatic fallback would remove your ceiling without anyone choosing to, so resend without the field only when uncapped spending is acceptable.